Four document searches finish after running at the same time, and the application also wants to add a short note for Claude. It builds one user message for the Claude API, places all four results at the start, and puts the note after them. It does not spread the results across separate messages. This one-message, results-before-text layout is how an application should reply to parallel tool use, where a single response requests several independent tools.